**Troubleshooting `GET /v1/organizations/rate_limits` on the Claude API**

This endpoint lists an organization's Messages API rate limits, with one entry for each rate-limit group (a model family or an API-surface category).

*The request returns 404 when `model` is set.* The `model` query parameter asks for the single entry that contains the named model. A 404 has two possible causes: the model was not found, or it has no rate limits for your organization. Using an alias is not the problem, because the parameter takes aliases as well as full model names. Repeat the call without `model` and read each entry's `models` array to see which names are covered.

*A model appears for one organization but not for another.* The `models` list includes only models that the calling organization has access to, so two organizations can see different lists.

*`models` is `null`.* This is expected for any entry whose `group.type` is something other than `model_group`. Only model families carry model names and aliases.

*Some groups are missing from the result.* Check whether the request set `limit`, which caps the items per page at a number from 1 to 1000. If the cap cut the result short, `next_page` holds an opaque cursor. Send it back as the `page` query parameter and continue until `next_page` is `null`. Alternatively, drop `limit` and receive all matching entries at once.

*`next_page` is `null` on the first call.* Nothing has gone wrong. A request without `limit` gets every remaining entry in one page, and `null` signals that none are left.